**Building several test cases for one prompt**

Testing one prompt against many inputs meant supplying a separate set of values for its variables in each case and going through that process once per case. Every new case started with a click on the 'Add Test Case' button, and the resulting evaluation suite could be run again. This workflow appeared in a graded answer in Anthropic's July 2, 2024 Claude Cookbook guide on retrieval augmented generation (RAG) and reflects the Claude documentation as it stood then.